**Briefing note for advisors: clients approached about Anthropic stock**

Clients may ask about offers to buy into Anthropic, and clients who hold Anthropic shares may receive offers to purchase them in violation of Anthropic's transfer restrictions. Those restrictions are bylaw provisions that make a transfer void unless Anthropic's Board of Directors approved it.

**Named firm.** In its Help Center article on unauthorized stock sales, originally published February 11, 2026, Anthropic identified Unicorns Exchange as not authorized to buy or sell Anthropic shares. A sale or transfer of Anthropic stock, or of any interest in the stock, that a listed firm offers is void, and Anthropic's books and records will not reflect it.

**How the approach was made.** Ask how the client heard of the offer. Anthropic urges extra caution when:
- the offer came unsolicited through email, social media or a messaging app
- the seller describes access as "exclusive" or "limited-time"
- the client is being pushed to commit quickly
- payment is requested in cryptocurrency, by wire transfer or by another method that is hard to trace

**What the seller says about the deal.** Two further signs concern the transaction itself. One is a claim that the deal has been structured to avoid company restrictions. The other is an inability to supply documentation that the board approved the transfer.

**If the client appears to have been targeted.** The client can consider going to local law enforcement or to their securities regulator. Clients in the United States can report suspected fraud to the Securities and Exchange Commission (SEC) and can read investor alerts on Investor.gov. Anthropic also advises consulting a qualified financial advisor or attorney before any investment decision is made.